# Worked example: replacing the key behind a Claude Enterprise membership script

Priya is the primary owner of a Claude Enterprise organization. A nightly script reads the organization's members through the Admin API, authenticating with an Enterprise Admin API key, the credential that manages a Claude Enterprise organization within the limits of its scopes. She wants to swap that key for a fresh one.

Waiting is not an option, because an Enterprise Admin API key doesn't expire. Retiring it is something she has to do herself.

Her first move is to make the new key, following the usual Claude Enterprise creation steps. She lists the scopes that the script needs, since a scope can't be added to a key later. In claude.ai she opens **API** under **Organization settings**, finds the **Keys** section, clicks **Create key**, names the key, selects the scopes and clicks **Create**. The full secret, which starts with `sk-ant-api01-`, appears only once, so she stores it in her secrets manager straight away.

Next she points the script at the new secret and runs it, with the old key still untouched. Had she forgotten a scope that an endpoint needs, the call would fail with `403 Forbidden`, and the error message would name the scopes that the endpoint accepts. In her run every call succeeds.

Only after that check does she remove the old key. She returns to the API settings page at https://claude.ai/admin-settings/api-access, which is where Enterprise Admin API keys are deleted, and deletes it there.